`clear_thinking_20251015` is meant for conversations that carry thinking blocks from earlier turns, where it manages both context and prompt caching. Known as thinking block clearing, it is part of the Claude API's context editing beta. The Python SDK request below keeps thinking blocks from the last 3 assistant turns, with the turn in progress counted as one of them:

```python
response = client.beta.messages.create(
    model="claude-opus-5-6",
    max_tokens=16000,
    messages=[{"role": "user", "content": "Hello"}],
    betas=["context-management-2025-06-27"],
    context_management={
        "edits": [
            {
                "type": "clear_thinking_20251015",
                "keep": {"type": "thinking_turns", "value": 3},
            }
        ]
    },
)
```